`.AsAny()`, on the response unions that have it, lets Anthropic Go SDK code use a Go type switch to pick out the concrete variant. A union here is a flattened struct that can represent several types. Include a `default` branch for types the switch doesn't expect. The other route to a variant is its `.AsFooVariant()` method, where the name follows the variant. `Dog` and `Cat` below are illustrative.

```go
switch variant := animal.AsAny().(type) {
case Dog:
case Cat:
default:
	panic("unexpected type")
}
```